Before a release, a developer at a furniture retailer pastes agent identifiers from a full listing into a text file, one by one, so that she can check the history of each shopping-assistant agent.

The Anthropic CLI produces that list directly. On an `ant` list endpoint, `--transform id -r` emits one bare ID per line. `--transform` extracts fields with a GJSON path, so `jq` is not needed for this step. Line-per-ID output composes with `xargs`, which runs a command for each of her Claude Managed Agents:

```sh
ant beta:agents list --transform id -r \
  | xargs -I{} ant beta:agents:versions list --agent-id {} \
      --transform '{version,created_at}' --format jsonl
```

List endpoints in `ant` paginate automatically, so the IDs do not end at the first page. Adding `--max-items N` caps the total when she wants fewer.